**Q: I'm new to tool use with Claude. When I send the very first message, is the user's question enough, or does something else go with it?**

Something else goes with it. Tool use, the pattern that lets Claude obtain outside data through your application, begins with a step called the initial request. In that step your application sends Claude two things together: the question, and instructions on how to get extra data from external sources. For a question about current weather, the first message would carry the user's question along with details on how weather data can be retrieved. Claude can then ask for that data if the question requires it.